At a logistics startup, a Managed Agents agent on the Claude API drafts long shipment exception reports while dispatchers wait. The developer already gets quick output from Claude Mythos 5.2 in a separate Messages API tool and assumes the agent can use the same setup.

The model lists differ. Fast mode, the faster inference configuration that gives up to 2.5x higher output tokens per second at premium pricing, covers fewer models in Managed Agents. On the Claude API, Managed Agents has fast mode available for Claude Opus 5.5 and in research preview for Claude Opus 5. Claude Fable 5.2 and Claude Mythos 5.2 are listed for fast mode only under the Messages API.

The direct route is to give the agent Claude Opus 5.5 and set `speed: "fast"` on the agent's model object. Choosing Claude Opus 5 would first require contacting the account manager.